The 1-hour cache duration is the longer alternative to the 5-minute default for prompt caching on the Claude API. Its value depends on how many turns arrive after a pause. Anthropic found that with 1 turn in 10 following a pause, the 5-minute default cost 54% more. At 1 turn in 20, the two durations cost about the same. Choosing 1 hour carries no quality cost.